**`regeneration_failed` in the variant manifest contract**

`regeneration_failed` is a row status in the variant manifest, the table of design variants that the `design-space-explore` skill emits in the claude-for-manufacturing plugin (GitHub repository anthropics/claude-plugins-official). It marks a variant whose geometry self-intersected or whose features failed to rebuild at the extremes of a parameter range. The contract calls such failures normal, not a bug, and they do not abort the batch. Each one becomes its own row, and a `status_detail` explains what went wrong, as in the contract's sample:

```yaml
status: regeneration_failed
status_detail: "Rib fillets self-intersect at 5.0 mm wall with 4 ribs; feature Fillet3 failed to rebuild."
```